**Questions and answers on wiring permission relay into a Claude Code channel**

A channel is an MCP server that pushes events into a Claude Code session, and permission relay lets a two-way channel carry tool approval prompts to a remote person. Channels are in research preview, with explicit enabling required for Team and Enterprise organizations. The code is TypeScript with `@modelcontextprotocol/sdk`.

*How does Claude Code know that my server wants permission prompts?*

The server says so in its `Server` constructor, by listing a second experimental capability next to the ordinary channel one:

```ts
capabilities: {
  experimental: { 'claude/channel': {}, 'claude/channel/permission': {} },
  tools: {},
},
```

You also have to opt the server in with `--channels` or the development flag.

*Should every two-way channel add that entry?*

No. Add it only where senders are authenticated, since any person able to reply through the channel gains the power to approve or deny tool use.

*Where do I name the method that my handler listens for?*

Inside the Zod schema. `mcp.setNotificationHandler` dispatches on the literal in the `method` field, so the schema serves as routing key and validator at once:

```ts
import { z } from 'zod'

const PermissionRequestSchema = z.object({
  method: z.literal('notifications/claude/channel/permission_request'),
  params: z.object({
    request_id: z.string(),
    tool_name: z.string(),
    description: z.string(),
    input_preview: z.string(),
  }),
})

mcp.setNotificationHandler(PermissionRequestSchema, async ({ params }) => {
  // format the prompt and send it to your platform
})
```

*Can the remote person just answer "yes" or "approve it"?*

Neither counts as a verdict. The inbound handler's regex expects `yes <id>` or `no <id>`, where the ID is the prompt's `request_id`. Text in another shape goes to Claude as a normal message, and the dialog in the local terminal remains open.